Resumable Messages (beta) affects what a developer can do when a Claude Messages API stream reaches `max_tokens` or the server timeout. If the request enables the feature, such a stream ends with a stop reason. The `message_delta` event is the place to look next: if it has a resumption token, the stream can be resumed. The server timeout doesn't always end this way, because in some cases it ends in a `timeout_error` instead.